# First-day questions about the MCP Inspector

**What actually runs when I type `mcp-inspector`?**
A launcher runs first. It reads the flags it owns and passes all other arguments to one of three clients: web, CLI, or TUI (terminal UI). Flags are defined per client, which is why a CLI-only option such as `--method` is unknown to the other two.

**I have no Model Context Protocol server of my own yet. Is there anything to connect to?**
Yes, if the web backend is the one that creates your catalog, the Inspector's writable server list. It seeds three samples under `mcpServers`:

- `filesystem-server-default` is a stdio server started with `npx -y @modelcontextprotocol/server-filesystem /tmp`.
- `everything-server-default` is a stdio server started with `npx -y @modelcontextprotocol/server-everything`.
- `example-server-default` has the type `streamable-http` and the URL `https://example-server.modelcontextprotocol.io/mcp`.

**Can I use `--transport` or `--server-url` to adjust one of those catalog entries?**
No. Both flags are available in web, CLI, and TUI, but they apply only to ad-hoc targets, meaning a server named on the command line in place of a file. `--transport <type>` takes `stdio`, `sse`, or `http`, and `--server-url <url>` gives the address of an SSE or HTTP server:

```bash
mcp-inspector --server-url https://api.example.com/mcp --transport http
```

**The package installed a command called `mcpdo`. Is that a fourth mode?**
It is not. `mcpdo` is the experimental connection client, delivered as a second bin that is separate from `mcp-inspector`. You cannot reach it through the launcher, and it takes no mode flag such as `--web`, `--cli`, or `--tui`.